Tabular Diligence Review and Issue Extractor are two diligence agents in the `corporate-legal` plugin of Anthropic's Claude for Legal. Tabular Diligence Review runs a tabular review over a data room, with one row per document and every cell cited. Issue Extractor reads documents in the VDR (virtual data room) and extracts issues according to house categories and materiality thresholds. Both produce drafts for attorney review. Their commands are, respectively:

```
/corporate-legal:tabular-review
/corporate-legal:diligence-issue-extraction
```